A data engineer's nightly job collects every page and site that her company has made in Claude, but the totals come up low. Her loop stops as soon as a batch comes back empty.

That stopping rule is wrong for `GET /v1/compliance/apps/code/artifacts` in the Claude Compliance API. Pages may be short or empty while `next_page` is still set, and `has_more`, which only says whether `next_page` is set, may be true when the next page is empty. She should pass each `next_page` token as the `page` query parameter until `next_page` is absent. The token is opaque and its format may change without notice, so her Python code passes it along unparsed:

```python
import os, requests

url = "https://api.anthropic.com/v1/compliance/apps/code/artifacts"
headers = {
    "anthropic-version": "2026-10-21",
    "Authorization": f"Bearer {os.environ['ANTHROPIC_COMPLIANCE_API_KEY']}",
}
items, params = [], {}
while True:
    body = requests.get(url, headers=headers, params=params).json()
    items += body["data"]
    if not body.get("next_page"):
        break
    params["page"] = body["next_page"]
```